**Allow creating new API keys** and **Allow creating new API keys in default workspace** are two settings on the Security page of the Claude Console (`platform.claude.com/settings/security`). An organization admin uses them to turn off key creation. The first applies to the entire organization. The second is narrower and affects only keys that are scoped to the default workspace.